The Files API and the code execution tool of the Anthropic API combine in a typical five-step workflow. The developer uploads a data file, such as a CSV, with the Files API. Next, the developer adds a container upload block carrying the file ID to the message and asks Claude to analyze the data. Claude then writes and executes code to process the file. Finally, Claude can generate outputs, such as plots, that the developer can download.